**Testing the login from a member's seat**

Rosa maintains a logistics company's shipment-tracking MCP server, which Claude Enterprise reaches through an MCP tunnel. The identity provider is private, so she routed Claude's token calls through the tunnel, and an Owner added the connector. So far her only evidence is that the configuration files look right. She wants to see a real login succeed.

The check happens in claude.ai. Rosa opens her own connector settings and connects the server's connector there.

The device she uses matters, because an OAuth sign-in has two callers. Claude calls the metadata and the token endpoint, while the member's browser calls the authorization endpoint, which is the sign-in URL. That URL must be public or on a corporate network that the device is on. If the company's sign-in page loads only on the corporate network, Rosa runs the test from a laptop on that network.